**Detecting whether a prompt change made routing worse**

Spotting a regression between two system prompts takes ground truth and a fixed version for each run. One workable method with Claude Managed Agents is to label a set of inputs, open a separate session per input pinned to one agent version, count correct answers per category, and repeat for the other version. A category whose count drops has regressed. This approach, applied to 20 labelled support tickets spread over 4 teams, is demonstrated in the Claude Cookbook's "Managed Agents tutorial: prompt versioning and rollback" from April 7, 2026.